Get Plugin (`GET /v1/organizations/plugins/{plugin_id}`), in the Plugins API for Claude Enterprise organizations without HIPAA readiness enabled, returns a `BetaPlugin` object. Its example 200 response identifies the Plugin with `id`, `type` set to `"plugin"`, `name` (`code-review-helper`), `display_name` (`Code Review Helper`), `description` and `manifest_version` (`1.2.0`). It also shows `marketplace_id` with the `marketplace_` prefix, `owner` as `{"type": "organization"}`, `created_by` with `email_address`, `type` (`user_actor`) and `user_id`, and the timestamps `created_at` and `updated_at`.